The `build-mcp-server` skill, from Anthropic's mcp-server-dev plugin, lists in its description the requests that should trigger it. They are "build an MCP server", "create an MCP", "make an MCP integration", "wrap an API for Claude", "expose tools to Claude" and "make an MCP app". Beyond those phrases, the skill is also meant to be used whenever the user discusses building something with the Model Context Protocol, which is what MCP stands for.